Step 1 of the `ncr-writeup` skill, in Anthropic's Claude for Manufacturing plugin, captures the finding for a nonconformance report in structured form. The fields are part and revision, production work order, lot, the operation it was found at, quantity found, the measured or observed condition, who found it, and when, with its timezone. The measurement is taken as recorded, with its gage. A characteristic measured on a gage whose calibration has lapsed is a finding of its own, so the date is checked if one is available.